LiteLLM gateway users have three ways to prevent a timeout while Claude thinks at length, and any one is enough. The problem arises because LiteLLM's OpenAI-format routes, such as `/chat/completions`, drop the Claude API's empty stream events. The first option is a higher client timeout. The second is LiteLLM's `/v1/messages` route. The third, for a LiteLLM proxy, is giving `sse_keepalive_ping_interval_seconds` the value `15` under `litellm_settings` in the proxy's configuration file.